A freelance developer has three changes ready for the Computer Use Demo in anthropics/claude-quickstarts: a fix for a bug, a new feature, and a restructuring of some existing code. He wonders which will be accepted and whether he can send them together.

The contribution policy in the demo's CONTRIBUTING.md treats them differently. Bugfixes, along with documentation updates that address correctness issues, are always welcome, so his fix falls in that group. The feature and the refactor are what the policy calls major changes, a category that also covers documentation updates going beyond correctness. Major changes are accepted at the sole determination of the maintainers, so neither is guaranteed a merge.

Packaging matters too. The maintainers require each major change to be submitted in a separate Pull Request, so the feature goes in one and the refactor in another.